An accountant closing the year for a consulting firm has a mixed list of lookups: the firm's account structure, recent bank activity, the categories used to tag entries, supplier and client records, and a summary of 1099 reporting.

The Xero plugin for Claude has a tool for each item among the 20 on its marketplace listing: `get_chart_of_accounts`, `get_bank_account_transactions`, `get_tracking_categories`, `get_contacts` and `get_1099_report_summary`. A chart of accounts is the list of accounts that a business uses to record its transactions. After adding the plugin, she can put these questions to Claude in one conversation. The listing says that Claude connects to Xero with read-only access and that retrieved data is used only to answer her questions and is never stored between sessions.